**Questions about overrides in Claude Code 2.1.321**

Several things that could be replaced, redirected or respelled are held fixed in Claude Code 2.1.321.

*Can a PostToolUse hook rewrite a user's answer in a Cowork cloud session?*
No. In Cowork cloud sessions, a PostToolUse hook can no longer replace the answer to AskUserQuestion, and it can no longer replace the plan in ExitPlanMode's result. Claude reads the originals.

*Can a connected client move a Remote Control session elsewhere?*
It can't anymore. The session keeps the folder it was started in.

*Will an environment variable redirect the Claude apps gateway?*
Not for Bedrock, Vertex or Foundry upstreams, which ignore `ANTHROPIC_*_BASE_URL` variables in the gateway's environment. The way to reach another endpoint is to set `base_url` on the upstream.

*Can someone add a marketplace under a name that managed `extraKnownMarketplaces` declares?*
Not from another source. An entry that came from elsewhere is hidden, and the plugins the declared marketplace lists get reinstalled from it. If this is a take-over from an undeclared source, saved data is set aside for `cleanupPeriodDays`. Options and secrets remain set aside until this command runs:

```bash
claude plugin restore-set-aside
```

*Does writing `/bin/cp` avoid the path checks on `cp`?*
It doesn't. Spelling `cp` or `mv` by a path now brings the same path checks as the bare command names.